# Context and compaction errors in Claude Code

Claude Code groups messages about an over-long conversation under request errors. They read the same in the CLI, the Desktop app and cloud sessions, because all three wrap the same Claude Code CLI.

The basic wordings are `Prompt is too long` and `Input is too long for requested model`. Several variants add detail, mostly about compaction, the operation that the `/compact` command runs:

- `Prompt is too long · automatic compaction failed:`
- `Prompt is too long · the provider said:`
- `Prompt is too long · compacted`
- `Compacted, but the messages alone are still`
- `Compacted, but nothing more can be compacted`

One kind of conversation is beyond the reach of compaction. When the whole conversation is a single exchange, Claude Code cannot compact it, and it says so with `Prompt is too long · this conversation is a single exchange` or `A single-exchange conversation cannot be compacted`.

Reaching the context limit produces a message that lists the way forward. `Context limit reached · /compact or /clear to continue` offers two commands, while `Context limit reached · /clear to continue` offers only `/clear`. The output of the `/context` command can report an overage in tokens as `Context exceeds the ...-token limit by ... tokens`, which belongs to the request errors as well.

`Could not compact` comes with a two-branch rule. If the message names a command, that command is the one to run. If it names none, the user fixes any error that the message shows and then runs `/compact`.